Halfway through a test-fixing session, Aiko, a QA engineer, sees Claude Code do something odd and wants to report it to Anthropic straight from her terminal. She types:

```
/bug
```

She gets an error instead. Aiko's organization uses Claude Code on Claude for Enterprise with Zero Data Retention (ZDR), the arrangement under which Anthropic doesn't store prompts and responses once the response is returned, except to comply with law or combat misuse. Under ZDR, feedback submission is disabled, since submitting feedback sends conversation data to Anthropic. Switching commands won't help her: `/feedback`, `/bug` and `/share` are all covered by the same rule. The three commands are blocked in the backend, and the error indicates that the organization's policies do not allow that action.